Batch prediction jobs in Google Cloud exclude resumption tokens in both directions on Claude Models on Google Cloud (Google managed). A request inside such a job is never given a token, and it is not permitted to include one either. Resumption tokens are part of Resumable Messages, a beta feature in which a stopped response can return a token that a subsequent request uses to continue the turn. Amazon Bedrock has a matching restriction for requests in its batch inference jobs.